**Q: Miggo MCP server tool names: is there a scheme?**

There is. The tools shown on Miggo's Claude marketplace listing join a resource type to one of four endings. The six resource types are `services`, `endpoints`, `third_parties`, `findings`, `vulnerabilities` and `dependencies`, and each has a tool ending in `_search`, `_get`, `_count` and `_facets`. For findings, the full set is:

```
findings_search
findings_get
findings_count
findings_facets
```

The other five resource types repeat that shape, which gives names such as `services_search`, `vulnerabilities_count`, `third_parties_get` and `dependencies_facets`. Knowing the six prefixes and the four endings is enough to reconstruct every tool name that the Miggo listing shows.